The `enabled` field in a hookify rule's YAML frontmatter is a required boolean that activates or deactivates the rule. Hookify is a plugin in Anthropic's claude-plugins-official repository whose rules show messages when patterns match. With the value `true`, the rule is active. With `false`, the rule is disabled and won't trigger. Because the field can be toggled, a rule can be switched off while its file stays in place.

```yaml
enabled: true
```